A support tool that calls the Claude API might seem slow to its users while its developer cannot say where the delay comes from. Locating the wait is a measurement job, and Claude Code has a tool for it in the Claude API skill. The skill's `/claude-api` command takes a subcommand that finds where the application waits for the API, and its name is `latency-optimize`:

```
/claude-api latency-optimize
```